API credentials and rotating OTLP bearer tokens for OpenTelemetry export are poor candidates for a Claude Code settings file's environment variable block, the `env` key. Anything written there sits unencrypted, as plain text, in the file and is handed to each subprocess that Claude Code launches. For the rotating token, the setting to use is `otelHeadersHelper`, and for API credentials it is `apiKeyHelper`.